# Troubleshooting Claude API tracing: span volume and destination changes

API tracing exports spans for Claude API requests to an OpenTelemetry destination, also called a telemetry destination. These entries cover changes from December 2026.

### The collector receives a surge of spans while a Message Batch runs

The Claude API emits `anthropic.messages.create` spans for the requests in a Message Batch as it processes them, so a large batch can send many spans. To turn them off for one batch, send that batch's create request with a `traceparent` header whose sampled flag is off.

### Prompts and replies from a batch appear in the traces

This is expected when the destination is set to Full content, because the batch's spans then include the requests' prompts and replies. A `traceparent` header with the sampled flag off on the create request stops the spans for that batch.

### A script can no longer edit a telemetry destination

Since December 9, 2026, API keys from the Claude Console, Admin API keys included, can only view and test destinations. Adding, changing, disabling, or deleting one takes one of three routes:

- the Claude Console
- an admin sign-in to the `ant` CLI
- a service account's `org:admin` token

With a sign-in or a token, leave `ANTHROPIC_API_KEY` unset.

### A new Admin API key reaches only one organization

New Admin API keys from claude.ai and the Claude Console cover a single organization, while existing keys keep their access. Keys that work across all of a parent organization's organizations are created at admin.claude.com. That requires the parent to be enrolled in Centralized Management (out of beta since December 8, 2026) and to include a Claude Enterprise organization.